Who an agent may delegate to, and whether it may start workflow runs for jobs with many pieces, are configured side by side when the agent is created in Claude Managed Agents (beta). The delegation list lives under `subagents`, the workflow switch under `workflows`, and both are wrapped in an object typed `multiagent_20261001`. The Python SDK takes that object as the `multiagent` parameter of `client.beta.agents.create` and sets the `managed-agents-2026-04-01` beta header itself.

```python
agent = client.beta.agents.create(
    name="Research assistant",
    model="claude-opus-5-6",
    system="Delegate independent sub-questions to copies of yourself. Start a workflow run when dozens of sources need reading.",
    multiagent={"type": "multiagent_20261001",
                "subagents": {"type": "enabled", "predefined_agents": [{"type": "self"}]},
                "workflows": {"type": "enabled"}},
)
```